A tool call can be held up because the infrastructure you run has not yet sent back the tool's result. In Claude Managed Agents (beta), this case arises with a self-hosted sandbox, and the event that waits is `agent.tool_use`. Hosting the sandbox yourself also means that the decision to keep or erase tool inputs and outputs copied onto your infrastructure belongs to you.